A finance manager asks an internal-tools developer for a finer split of one line in the monthly Claude activity summary: by kind of work and by person. The developer has been estimating the split by asking team leads.

When that activity comes from Claude Tag, the usage reports can supply it. Version 0.124.0 (2026-09-04) of the Anthropic TypeScript SDK added Claude Tag category and user breakdowns to usage reports, so a reporting script on 0.124.0 or later can pull Claude Tag usage by category and by user.

The same release added support for sending a workspace ID on more endpoints than before. If the developer's tooling passes a workspace ID with its requests, 0.124.0 is also the version where that wider endpoint support began.